The support desk of an agriculture advice service lets the Claude API choose a backup model for declined questions, yet some users still see a refusal and the logs show no error. The service sends `"fallbacks": "default"` with the `server-side-fallback-2026-07-01` beta, which means default routing: the refusal's category selects the next model.

Several cases explain the logs. Routing goes one level deep, so a refusal from the selected model becomes the response. The first refusal stands when its category has no recommended model or is excluded from server-side fallback. Models that you can't access are removed silently, and the refusal also stands if none remains for the category. A requested model that has no fallback models simply runs alone.

The service should therefore keep its refusal-handling code in place.